Error reports from sessions on Claude Code self-hosted runners are uploaded to Anthropic only if the session's account has error reporting enabled. An operator who wants them stopped can set `DISABLE_TELEMETRY=1` or `DISABLE_ERROR_REPORTING=1`, and one of the two is enough. Where the uploads do run in this Team and Enterprise public beta, the egress rules need port 443 open to their destination, `browser-intake-us5-datadoghq.com`.